A backend developer at an organization under HIPAA keeps a hook in his personal Claude Code settings that calls an MCP tool as a check on other calls. After his administrator blocks that tool, the hook stops firing, yet the call it guarded still runs.

This is the `blocked-tool` rule of the `hipaa-default` mod, in `hooks/rules/blocked-tool.ts`. A mod is a plugin built on a hooks module. The rule hooks the `tool.check` event where `ceiling` is `deny`, the value a blocked tool carries. It refuses the call of a person's mod or a built-in mod, by any road. It also refuses the call of a settings `mcp_tool` hook not known as the organization's, such as his. That hook is skipped while the call it guards goes on. The refusal names the tool, so he can see which block he met.